`pause_turn` on a Claude message thread (beta Messages API feature for server-stored conversations, header `message-threads-2026-08-12`) calls for a resume, not a new turn. Send a continue request that points at the paused response's `id` and carries no messages:

```json
{
  "thread": {"type": "continue", "previous_message_id": "<paused response id>"},
  "messages": []
}
```

Only the thread-related fields are shown. Hold back any new `user` message while the turn is paused. Should the request return a 404, replay: send your full copy of the conversation in a new create request, with the paused response included.